The IAM actions for calling Claude Platform on AWS number three or four, depending on the authentication method:

- `aws-external-anthropic:CreateInference`, granted on the workspace, is required for SigV4 (Signature Version 4) callers and API key callers alike.
- `sts:GetWebIdentityToken` is required for both.
- `sts:TagGetWebIdentityToken` is required for both.
- `aws-external-anthropic:CallWithBearerToken` is needed in addition when the principal authenticates with an API key.